**Where YUV conversion belongs in a .NET Zoom Video SDK app**

Because the C++/CLI wrapper already converts YUV video, the C# layers above it do not need their own copy of that logic. On this basis, the production quality review in the Zoom plugin's Windows UI integration guide (Anthropic's knowledge-work-plugins repository) advises deleting the extra code from both ZoomVideoSDK.WPF and ZoomVideoSDK.WinForms. The severity differs between them, low for WPF and info for WinForms, but the review names the finding identically in each case: "Duplicate YUV conversion".